**Q: I'm new to Claude with PHP, and a teammate mentioned models called Haiku 5.5, Fable and Mythos. Which SDK release do I need so that it knows about them?**

It depends on the model. The Anthropic PHP SDK added `claude-haiku-5-5` in version 0.56.0, released on 2026-10-07. That release also brought typed tool calls for the computer and browser toolsets.

The other two came about a month later: version 1.7.0 (2026-11-09) added `claude-fable-5-2` and `claude-mythos-5-2`. A project on 1.7.0 or later therefore has an SDK that includes all three. Keep in mind that upgrading from a 0.x release to 1.7.0 crosses 1.0.0, which was marked as a breaking change.